# Filling in the key instructions for one user profile, step by step

An Organization Admin on Claude Platform has onboarded a customer whose approved user profile ID is `uprof_011CZkZCu8hGbp5mYRQgUmz9`. The customer holds its own bucket under Enterprise Frontier Safeguards (EFS, in beta) and wants its own encryption key too. The admin downloads Anthropic's template, `customer-key-setup.md`, which contains these lines:

```markdown
- Organization ID: <ORGANIZATION_UUID>
- User profile ID: <USER_PROFILE_ID>
```

**First edit: the organization.** The admin's company has an internal organization and another that carries customer traffic. The traffic-carrying one is correct. Its UUID appears on the Claude Console's organization settings page, and the admin drops the `org_` prefix before pasting it over each `<ORGANIZATION_UUID>`.

**Second edit: the profile.** Each `<USER_PROFILE_ID>` becomes `uprof_011CZkZCu8hGbp5mYRQgUmz9`.

**Third edit: the return route.** The admin writes in where the customer should send the key details.

What the customer does with the profile ID depends on the cloud, and two clouds treat letter case in opposite ways:

| Cloud | Added next to the organization marker | Value for this customer | Sent back |
| --- | --- | --- | --- |
| Google Cloud KMS | Label `anthropic-efs-user-profile` | `uprof_011czkzcu8hgbp5myrqgumz9` (lowercase) | The key's full resource name |
| Azure Key Vault | Tag `anthropic-efs-user-profile` | `uprof_011CZkZCu8hGbp5mYRQgUmz9` (capitals kept) | Vault URI, key name and tenant ID |

On Google Cloud the new label goes on at the point where the guide adds the organization label. On Azure the new tag goes on where the guide adds the organization tag.